A software engineer wonders why she should bother running two AI agents, one to write and one to check, when a single agent could be told to write and then review its own work. Anthropic's article "Common workflow patterns for AI agents—and when to use them" (March 5, 2026) gives the reason behind this setup, which it calls an evaluator-optimizer workflow: one agent generates content and another evaluates it in a repeated cycle. According to Anthropic, the key insight is that generation and evaluation are different cognitive tasks. Splitting them lets each agent specialize. The generator concentrates on producing content, while the evaluator concentrates on applying consistent quality criteria. In her system, one agent would be set up only to produce the work and the other only to judge it against the same criteria every round.